**`ce-user-management-2026-07-13` and Claude Enterprise**

`ce-user-management-2026-07-13` was the beta value sent on group and custom-role requests to the Admin API for Claude Enterprise (claude.ai) organizations:

```
anthropic-beta: ce-user-management-2026-07-13
```

On August 19, 2026, the user-management endpoints, which handle members, invites, groups, and custom roles, came out of beta. The header became unnecessary on group and custom-role requests, and any request that still included it was accepted unchanged.